**Aren't unknown schema keywords just ignored?**

*I've always left `nullable` in my schemas, and Claude Sonnet 5.5 never objected. I figured anything unrecognized gets skipped.*

That assumption fails on Claude Sonnet 5.6. With structured outputs or strict tool use, most keywords that aren't part of JSON Schema produce a 400 error, and `nullable` is one example of such a keyword. Claude Sonnet 5.5 accepting a keyword tells you nothing about whether Claude Sonnet 5.6 will.

Go through every schema you send with either feature, and remove or replace the nonstandard keywords before switching models. If the cleanup changes tool definitions, use the updated tools in new conversations, because the API checks that tools before a returned thinking block are unchanged.